**State to keep between events when an agent has custom tools (Managed Agents, Rust)**

Two facts must survive from one event to the next in a Claude Managed Agents (beta) loop. First, which calls have you approved that still await the server's echo? Second, which calls have a result already, given that the server's result can show up ahead of the call? A Rust client stores the former in a `HashMap` keyed by `call.id` and the latter in a `HashSet` of IDs. Each `UserCustomToolResult` event takes its ID out of the map and puts it in the set, and an `AgentCustomToolUse` whose ID is in the set gets skipped.